**I thought Claude had always verified that the thinking blocks I return match the conversation. When did that start?**

It started with Claude Fable 5.1 (model ID `claude-fable-5-1`), the first model that checks sent-back thinking blocks against the conversation that produced them. That comparison is called the prefix check.

The check matters when you shorten a conversation on the Claude API and keep later turns. Thinking in those turns fails if your code wrote the summary, and can stay valid if the API wrote it through compaction, which is in beta. Claude Fable 5.1 is also a suitable model for testing this. Use a model that runs the check for every step of the test, since a model that can't read a thinking block drops it with no error.